**My app uses a plain HTTP library. Does the URL or the version header change depending on how I log in to the Claude API?**

No. A raw call to Claude's Messages API is a `POST` to `https://api.anthropic.com/v1/messages` in either case. The Claude Platform quickstart sends the same two headers whether the caller uses an API key or an access token from a sign-in with `ant`, the command-line tool for the Claude API:

```text
content-type: application/json
anthropic-version: 2026-10-21
```

Only the authentication header differs between the two setups. You can therefore hard-code the method, the URL and these two headers in your client, and add the credential header separately according to which credential you hold.